`try_next().await?` is the call to loop on when reading paginated results with Anthropic's beta Rust SDK for the Claude API. It belongs with `.auto_pager()`, which you call on a `list()` call in the place where `.await` would otherwise go. The SDK then fetches all the pages as the loop proceeds. Awaiting `list()` directly returns only one page.